`tools` and `mcp_servers` are two distinct fields on an agent in Claude Managed Agents (beta). The first holds the tools available to the agent and can combine pre-built agent tools, MCP tools and custom tools. The second names the MCP servers that provide standardized third-party capabilities. SDK spellings of the second field differ: Java and PHP use `mcpServers`, C# uses `McpServers`, and Go uses `MCPServers`.